**Q: My assumption is that when I ask Claude something through the IHME GBD connector, it runs its own estimates and produces fresh numbers. Correct?**

No, that is not how it is described. According to its Claude marketplace listing, the IHME GBD connector retrieves results directly from the database of the Global Burden of Disease (GBD) study, which belongs to the Institute for Health Metrics and Evaluation (IHME). The listing states plainly that the connector "does not model or generate new values." If you ask for the top causes of death in Nigeria, for example, the connector looks up GBD results for that question instead of computing an estimate of its own.